**How Claude Haiku 4.5 handles thinking from earlier turns**

Thinking blocks hold the reasoning that Claude produces before it answers or calls a tool. Developers send these blocks back to the Claude API with the rest of the conversation history, and the model determines which of them stay in the context. Most current models, Claude Opus 5.5 and Claude Haiku 5.5 among them, keep thinking from all earlier turns by default. A smaller group keeps only the turn in progress: Claude Haiku 4.5 and, on platforms that still serve them, Claude Sonnet 4.5, Claude Opus 4.1, Claude Opus 4 and Claude Sonnet 4. These models are said to strip earlier thinking.

Stripping is set off by one kind of event, a user message that isn't a tool result. Messages with the user role come in two sorts here. One carries a `tool_result`, the output of a tool that Claude asked for; it continues the turn in progress, and that turn's thinking blocks stay. The other, such as a typed follow-up question, is not a tool result, and on Claude Haiku 4.5 its arrival removes every earlier thinking block from the context.

The removal happens on the API side. A request can contain the old blocks in full, and the API still handles it as though they had never been written, so the developer doesn't have to delete them.

Prompt caching feels the effect directly. Because the processed messages now differ from the cached ones, the cache misses starting at the first thinking block that was removed and continuing through everything after it. Cached tools and the system prompt are kept.